A team lead reviewing a planned refactor asks whether the items on a worklist have to be done in the order they are numbered, or whether she can pull forward the one she cares about most.

The support-desk "as-tool" example run in anthropics/single-agent-loop-kit shows a person doing just that. The change that calls `diagnostics` as a tool was item 4 of the worklist, and the person chose it and had it taken first. The work lives on the branch `as-tool-diagnostics`, and its results were compared with the `baseline` variant. According to the run's README, Claude Code otherwise worked from the runbook prompt; the single difference was that the person asked for this one change instead of the returns fold.